**The hybrid approach to hooks in plugin-dev**

The hybrid approach in the plugin-dev hook migration guide for Claude Code plugins places a command hook, which runs a script, and a prompt hook, which an LLM evaluates, in the same `"hooks"` array for multi-stage validation:

```json
{
  "PreToolUse": [
    {
      "matcher": "Bash",
      "hooks": [
        {
          "type": "command",
          "command": "bash ${CLAUDE_PLUGIN_ROOT}/scripts/quick-check.sh",
          "timeout": 5
        },
        {
          "type": "prompt",
          "prompt": "Deep analysis of bash command: $TOOL_INPUT",
          "timeout": 15
        }
      ]
    }
  ]
}
```

Fast deterministic checks fall to the command hook, and complex reasoning falls to the prompt hook.